A developer argues in code review that a weather site is harmless to allow for her travel-planning agent, since the agent can only read from it.

The openshell-policy quickstart in anthropics/claude-quickstarts warns against that reasoning. Every host allowed in a ceiling, the signed file that caps an agent's network access in NVIDIA OpenShell sandboxes, is a way out for data. `access: read-only` means the methods GET, HEAD and OPTIONS on every path. Data can still leave: a query string, a header or a GET body carries it to whoever runs the host.

She should also find out whether the host offers a WebSocket upgrade, because an upgrade ends inspection. Once a server answers 101, OpenShell relays bytes both ways with no further checks. A host that offers one should not be allowed unless she accepts that.